**Getting an agent to review tool output before acting**

A test run comes back with partial failures, and the useful move is to judge what the output really shows before choosing the next command. A prompt can ask Claude to do this: assess the quality of the tool results carefully, plan and iterate using the new information, then take the best next action. Thinking is especially valuable for this kind of reflection after tool use. On the Claude API, reasoning that happens between tool calls is called interleaved thinking, and it responds to prompting the same way thinking before a reply does.